**If we turn off Access Transparency, I assume the transparency log gets wiped and we start from scratch when we come back?**

No. The transparency log, in beta on the Claude Compliance API, never expires, and Anthropic leaves its entries in place. It survives disenrollment and even deletion of the organization, since removal of entries is precisely what the log is designed to detect.

After you stop using Access Transparency, the same endpoints keep serving your log. Enable the feature again and the existing log carries on.

One consequence: entry bundles, the batches of leaf bytes, contain each event's leaf fields (the event fields serialized into the log). Those fields therefore last as long as the log does.